**Is signing in with Claude stable enough to ship in production?**

I assumed that anything documented on Claude Platform was generally available. Can I treat signing in with Claude as a finished, stable API?

**Answer:** No. Signing in with Claude is a Beta Service, which means it is prerelease software. Anthropic provides it under your agreement with Anthropic, such as the Commercial Terms of Service, together with the Service Specific Terms. While the beta runs, its endpoints, its parameters and its behavior can all change, so an integration that works today may need updates later. Anthropic also cautions that it might not be suitable for production use. Weigh that caution before you make it part of how your users create accounts or log in.